**ZDR and scheduled deployments in Claude Managed Agents: eligible or not? And how long do transcripts stick around?**

Scheduled deployments are not eligible for zero data retention (ZDR), with one exception: self-hosted Managed Agents under Legacy ZDR. Outside that case, don't treat this beta feature as ZDR eligible.

On the second question, a scheduled deployment lets an agent start sessions on a cron schedule, and sessions are stateful resources. A session's transcript persists until you delete it, so a transcript from a scheduled run remains after the run has finished.